Each morning a replenishment coordinator wants to see what was done about items running short, without reading a full weekly review. StockPilot, the inventory-agent project from Workshop W5 of Code with Claude 2026, covers this in its `weekly-report` skill through the Daily cadence, triggered by phrases such as "run the check" or "the sweep".

The Daily report is a low-stock list with the action taken for each SKU, and it ends with one summary notification. It is derived from the weekly template, whose sections are Stockouts, Low Stock, Open POs and Forecast Risk. For the daily version, the skill says to drop the Open POs and Forecast Risk sections and to lead with the actions taken, so those actions are the first thing the coordinator reads.